**Threat model: stolen credentials for a role holding `AnthropicInferenceAccess`**

Suppose someone obtains the credentials of an IAM role on Claude Platform on AWS whose only policy is `AnthropicInferenceAccess`, the narrowest AWS managed policy able to run synchronous and batch inference. What could that person do?

**Spend.** The policy adds five actions to what `AnthropicReadOnlyAccess` grants (`Get*`, `List*`, `CallWithBearerToken`): `CreateInference`, `CountTokens`, `CreateBatchInference`, `CancelBatchInference` and `DeleteBatchInference`. The intruder can send messages, start batches, and cancel or delete them.

**Read.** The `Get*` and `List*` wildcards reach every workspace. File contents, skill contents, batch results, session conversation history and memory store contents are all open. So are each agent and environment, all user profiles in the account, and the organization's usage and cost data. The Activity Feed is readable when the Compliance API is on. Among API resources, only those under Safety Cases lie outside the wildcards.

**Not extract secrets.**

| Visible | Withheld |
| --- | --- |
| Vaults | Credential secrets |
| Webhooks | Signing secrets |
| Encryption key ARNs and metadata | Key material |
| Telemetry destinations | Header values |

**Not reconfigure.** Uploading or deleting files is not granted. Neither is managing skills, user profiles, encryption keys or telemetry destinations, or mutating a workspace. Every Claude Managed Agents write (create, update, archive, delete, process, rotate) is also missing.

**Mitigation.** The read exposure is the part to shrink. Replace the managed policy with a custom policy listing only the actions the role actually needs.